**Seeing a group's roles, and where to change them**

A new analytics team has started at an online furniture retailer. Diego, the DevOps lead, wants to see which roles the team's Anthropic group carries and to add one more from his Terraform code.

He can do the first part in Terraform. The `anthropic_beta_rbac_group` data source of the Anthropic Terraform provider, currently in public beta, reads an RBAC (role-based access control) Group. Its `role_ids` attribute, a List of String, holds the RBAC Role IDs attached to that group.

Adding the role happens elsewhere. Role attachment is managed in the admin settings and is read-only on this API, so `role_ids` reports attachments but offers no way to create them. Diego has the extra role attached in the admin settings, then reads `role_ids` again to check that its ID appears.